**Paging through a long session transcript**

Displaying a past session one page at a time takes two numbers: how many messages to skip from the beginning and the most to return. In the TypeScript Agent SDK these are `options.offset` and `options.limit` of `getSessionMessages()`. If the project folder is known, pass it as `options.dir` so the session is looked for there; without it, every project is searched.

```typescript
import { getSessionMessages } from "@anthropic-ai/claude-agent-sdk";

async function page(sessionId: string, n: number) {
  return getSessionMessages(sessionId, { offset: n * 20, limit: 20 });
}
```